The critique framework inside the design-critique skill, which ships in the Design plugin of Anthropic's anthropics/knowledge-work-plugins repository, is a numbered set of five dimensions for reviewing a design. In order, they are:

1. First Impression (2 seconds)
2. Usability
3. Visual Hierarchy
4. Consistency
5. Accessibility

Each dimension comes with its own short list of questions or items to check.